**How to capture raw Zoom audio and video on Linux**

These steps follow the Raw Recording guide in the Zoom plugin, a partner-built Claude plugin in Anthropic's knowledge-work-plugins repository. Raw recording takes unprocessed audio and video frames directly from the Zoom SDK. In the C++ code below, a delegate is a class whose method receives the data.

**Step 1. Write the audio delegate.** Subclass `IZoomSDKAudioRawDataDelegate` and override `onMixedAudioRawDataReceived`. The audio arrives as mono 16-bit PCM at 16kHz or 32kHz. `GetBuffer()` and `GetBufferLen()` supply the bytes and their length.

```cpp
class AudioRawDataDelegate : public IZoomSDKAudioRawDataDelegate {
public:
    void onMixedAudioRawDataReceived(AudioRawData *data) override {
        std::ofstream file("meeting.pcm", std::ios::binary | std::ios::app);
        file.write(data->GetBuffer(), data->GetBufferLen());
    }
};
```

**Step 2. Write the video delegate.** Subclass `IZoomSDKRendererDelegate` and override `onRawDataFrameReceived`. Each frame is I420 (YUV 4:2:0), stored as contiguous planar data. Write the full-size Y plane first, then the U and V planes, each at half the width and half the height.

```cpp
class VideoRawDataDelegate : public IZoomSDKRendererDelegate {
public:
    void onRawDataFrameReceived(YUVRawDataI420 *data) override {
        int width = data->GetStreamWidth();
        int height = data->GetStreamHeight();
        yuvFile.write(data->GetYBuffer(), width * height);
        yuvFile.write(data->GetUBuffer(), (width/2) * (height/2));
        yuvFile.write(data->GetVBuffer(), (width/2) * (height/2));
    }
};
```

**Step 3. Turn raw recording on and subscribe.** Ask the meeting service for its recording controller and call `StartRawRecording()`. After that, hand each delegate to its helper. The audio subscription takes only the delegate, while the video subscription also takes a `userId` and the type `RAW_DATA_TYPE_VIDEO`, so it covers one given user's video.

```cpp
auto recCtl = m_meetingService->GetMeetingRecordingController();
recCtl->StartRawRecording();

GetAudioRawdataHelper()->subscribe(new AudioRawDataDelegate());
GetRawdataRendererHelper()->subscribe(userId, RAW_DATA_TYPE_VIDEO, new VideoRawDataDelegate());
```